Chidi owns a Claude Team organization at a design agency and has agreed to bring the agency's developer organization in Claude Console under the same company login. The Console admin is about to leave on a three-week trip.

Chidi needs a merge proposal, sent through Merge Organizations on claude.ai, which invites another organization to join his parent organization and share its single sign-on (SSO) configuration:

1. Click "Invite" under Merge Organizations.
2. Search for and select the organization, then click "Next".
3. Review the member count and click "Invite".

The proposal goes to the invited organization's Admins/Owners in an email with the subject "Parent Organization Update: New Member Organization Proposed". It must be approved within 14 days, so Chidi should get the approval before the trip or wait until the admin returns to send the proposal.